**An empty last batch in an interactive Claude Code session**

An assistant message that closes with a newline has a side effect for MessageDisplay hooks in interactive Claude Code runs: the last batch arrives with nothing in `delta`, the field for newly completed lines. A script that acts only on non-empty text would skip that call and miss the end of the message. The end-of-message signal to use is the `final` field, which is set to `true` on that closing batch.